To see who belongs to a Claude Enterprise organization, a script can ask the Admin API for the member list, which comes back newest first: the person who joined last appears at the top. Reading that list calls for the `read:members` scope on the Enterprise Admin API key. The endpoint that serves it is `GET /v1/organizations/users`, which the Python SDK exposes as `client.organization.users.list`:

```python
client = anthropic.Anthropic()

for user in client.organization.users.list(limit=20):
    print(user.id, user.email)
```